**Q: My Zoom Server-to-Server token response has no refresh token in it. That's expected, right?**

Yes. According to the zoom-oauth skill in the Zoom plugin for Claude, Server-to-Server OAuth, the flow for backend automation with no user involved, has no separate refresh flow. The access token expires after 1 hour, and the app then requests a new one. The response carries five fields, and `refresh_token` is not among them:

```json
{
  "access_token": "eyJ...",
  "token_type": "bearer",
  "expires_in": 3600,
  "scope": "user:read:user:admin",
  "api_url": "https://api.zoom.us"
}
```

The `expires_in` value of 3600 seconds is the one-hour lifetime, and `api_url` is `https://api.zoom.us`.